The competitive-brief skill, part of Anthropic's marketing plugin in the GitHub repository anthropics/knowledge-work-plugins, sets out four category strategies under its positioning guidance. They are to create a new category, reframe the existing category, win the existing category, or niche within the category. The first comes with a condition: if a company does something genuinely different, it can define and own a new category. The skill labels that route "high risk, high reward."